**`autoUpdaterEnforcementHours`: allowed values**

`autoUpdaterEnforcementHours` is a Claude Desktop configuration key for third-party (3P) deployments. It shortens the enforcement window, the 72 hours after a download at which the app restarts itself to install a pending update. The key accepts values from 1 to 72 hours, and anything above 72 is rejected, so it cannot lengthen the window. It also isn't a delay setting: an update usually installs before the window ends, whatever number is set.